**Memo to a new teammate: how our Claude API agent delivers reminders across models**

Our agent can run on several Claude models, so the function that delivers mid-loop text asks three questions in order.

First, does the model take a `role: "system"` message partway through a conversation? Support is limited to certain platforms and models. Where a platform offers it, all models with preserved thinking are covered. For a model that takes no system messages, a reminder travels as a text block in the user message.

Second, are we sending the beta header `mid-conversation-system-clear-at-2026-08-21`? With it, the reminder is turn-scoped: we set `clear_at: "next_user_message"` so that it lasts one turn, and place it after the user message that returns the `tool_result` blocks. Without it, we fall back to a plain system message that stays in place. Nothing ever clears those, so ten reminders leave ten messages for Claude to read.

Third, who wrote the text? An updated value from us, the operator, such as a new working directory, can go in a system message. Anything the end user typed while Claude was busy belongs in the results message instead, as a text block behind the final `tool_result`, added before we send. Please don't relay user words through a system message after tool results: Claude Sonnet 5.5 and Claude Haiku 5.5 can read them as a prompt injection and disregard them. If the turn used programmatic tool calling, or called a server tool still lacking a result, the words wait for the next user message.

One more branch is specific to Claude Sonnet 5.5. That model can ignore our own instructions and reminders as injection if one follows every tool result, so we never attach a reminder to each round.